A team that is adding people quickly while each person still uses AI alone faces a growing problem: agent performance can be affected more heavily the faster headcount climbs. The cause is information that sits with individuals rather than in a space the whole team shares. Claude Academy's lesson "Why multiplayer AI matters," part of its course on human-agent teams, names this siloed context, a side effect of single-player AI.